**Can Claude Cowork help me prepare for hostile questions on the board deck it built?**

It can, and it's well placed to. Claude Cowork has read every source behind the deck and knows where the weak points are, and the hardest board questions come from data you glossed over. Claude Academy suggests this stress-test prompt:

> You've seen all the raw data. Play devil's advocate — what are the three toughest questions the board could ask about this quarter, and where is our narrative weakest? Then update the speaker notes with how to handle each one, citing specific data points from the appendix.

The appendix here is the Excel data file Claude produced alongside the slides. Run the prompt before you present.